**Q: I asked Claude to close NCR-2026-0141, but the Quality Register couldn't be reached. Can I treat it as closed, or just edit the page myself?**

No to both. Under the `ncr-writeup` skill in the Claude for Manufacturing plugin, if the Quality Register (the site's list of nonconformance reports, or NCRs) cannot be read or written during a run, the close was not recorded. Claude is instructed to say so plainly: "NCR-2026-0141 was not closed in the register: [reason]. The Quality Register was not updated."

The skill's rule is never to report an NCR closed that was not written closed. The register also has no in-page editing, so its status cannot be changed by hand on the page.